**Asking for more when usage runs out**

Noor, a paralegal whose firm uses Claude Enterprise, is stopped partway through a busy week. Her first instinct is to hunt through the staff directory for whoever controls the account and send an email.

She doesn't need to leave Claude. Users are notified in-product as they approach their spend limit, and once they hit it they can click "Request more usage" to send an increase request to admins. Admins should tell users who the approver is and what turnaround to expect.

Her colleague Ben is paused too, though he has barely used Claude this month. His group uses a pooled budget, a shared pool that all its members draw from. Usage can pause when that shared pool runs out, even for someone who hasn't reached their own limit.